**Decision guide: what thesis-tracker does in each situation**

Thesis-tracker is a skill in the equity-research plugin of Anthropic's anthropics/financial-services repository. It instructs Claude on keeping investment theses, the arguments behind stock positions, up to date. What it calls for depends on where the user stands.

**Is there no thesis yet?** Claude builds one from eight items:

- the company's name and ticker
- the position, either Long or Short
- a core thesis statement of 1-2 sentences
- 3-5 key pillars, which are the supporting arguments
- 3-5 key risks that would invalidate the thesis
- catalysts, the upcoming events that could prove or disprove it
- a target price or valuation, showing the stock's worth if the thesis plays out
- a stop-loss trigger, the thing that would prompt an exit

**Does a thesis already exist and need updating?** Claude asks the user what the new data point or development is.

**Has nothing dramatic happened lately?** The thesis still needs a look. The skill advises a review at least quarterly, and it applies that schedule even in quiet periods.

**Does the user manage multiple positions?** In that case Claude offers to do a full portfolio thesis review.

**Will the work continue in a later session?** The skill tells Claude to keep thesis data in a structured format so that it can be referenced across sessions.